**Decision guide: who could enter the Claude 4 Invite Contest**

The Claude 4 Invite Contest offered existing Claude users a chance at four months of the Max plan for the Claude apps, a prize worth $400, in return for inviting friends and family to try Claude 4. Four checks settled whether a person could take part, and failing any one of them ruled the person out.

1. **Was the person an existing Claude user?** The contest was addressed to people who already used Claude.
2. **Which plan did the person have?** Free, Pro and Max users qualified. Team and Enterprise users did not, and neither did API users working through the Console.
3. **How old was the person?** The minimum age was 18.
4. **Where was the person located?** The eligible places were Argentina, Austria, Barbados, Bermuda, France, Germany, Ireland, Japan, Latvia, New Zealand, Serbia, South Africa, South Korea, Switzerland, the United Kingdom and the United States. Three US states were excluded: Florida, New York and Rhode Island.

A few cases show how the checks combined:

| Person | Outcome |
|---|---|
| Free user, 25, in Latvia | Met all four checks |
| Max user, 40, in New York | Excluded by location |
| Team user, 33, in Japan | Excluded by plan |
| API Console user, 29, in Germany | Excluded as an API user |
| Pro user, 52, in Bermuda | Met all four checks |

For any case that these checks left unclear, the place to look was the Claude 4 Invite Sweepstakes Official Rules, which held the complete eligibility requirements along with the rules of play.